**Q: How do we get into the Enterprise Frontier Safeguards public beta, and can someone help us deploy it?**

When Anthropic opened Enterprise Frontier Safeguards (EFS), its misuse-detection offering compatible with zero data retention, in public beta, it said that eligible customers would be notified with instructions for getting started. Two documents support the work: the developer docs cover how to set EFS up, and a security whitepaper explains how the architecture works. Companies that want outside help can deploy EFS through consulting partners, and Anthropic named Accenture, Deloitte, KPMG and PwC as examples.